**I'm still on `claude-opus-4-8`. Must I move to a 5-series model to resume stopped turns?**

No upgrade is needed: `claude-opus-4-8` supports Resumable Messages, the beta feature (header `resumption-2026-10-08`) that continues a stopped turn with a token. The supported models by family are:

- **Opus:** `claude-opus-4-8`, `claude-opus-5`, `claude-opus-5-5`, `claude-opus-5-6`
- **Sonnet:** `claude-sonnet-5`, `claude-sonnet-5-5`, `claude-sonnet-5-6`
- **Haiku:** `claude-haiku-5-5`
- **Fable:** `claude-fable-5`, `claude-fable-5-1`, `claude-fable-5-2`
- **Mythos:** `claude-mythos-5`, `claude-mythos-5-1`, `claude-mythos-5-2`

That's 14 models, and `claude-opus-4-8` is the only one with a version number below 5.